**Hints and complaints instead of actual requests: how do I get my Claude API classifier to read between the lines?**

Show it real cases. Customers often express needs indirectly, and Claude might misclassify such tickets, so plan for this in a `claude-haiku-5-5` router. "I've been waiting for my package for over two weeks now" contains no question, yet it might be an indirect request for order status.

Put some real customer examples of these implicit requests in the prompt, each paired with its underlying intent (what the customer actually wants). For particularly nuanced intents, go one step further and say in the prompt what sets each one apart. Stating the difference lets Claude apply the same distinction to other tickets.